**Work that outlasts a restart or update**

Stopping, restarting or updating a session's process no longer ended its long-running commands and workflows after the Claude Code release of June 29, 2026, and on Windows the background shells were handed off instead of killed. Workers lost to a daemon restart picked up where they had stopped once the agents view was next opened. Version 2.1.196 delivered these improvements to background sessions and background agents.